Medical questions, worries about money, and drafts of emails that feel hard to send are things people sometimes bring to an AI even though they would not share them widely. That raises the question of what the AI really knows after receiving such details. Claude Academy covers it in "What does AI know about me?", found under "Learning the basics" in the "How AI works" collection.